**Request rejected after I put a PNG in my tool's error**

*My tool renders a dashboard, and when the layout breaks I threw a `ToolError` with a picture of the broken result. The Claude API refused it. Anthropic TypeScript SDK, beta `toolRunner()`. What am I missing?*

An error result may contain only a string or text blocks, and the Claude API rejects anything else, images included. To let the model look at the failure, don't throw at all. Return the image from the tool's `run` function as an ordinary result:

```typescript
run: async (input) => {
  const result = await renderDashboard(input.url); // your own function
  return [
    {
      type: "image",
      source: { type: "base64", data: result.screenshot, media_type: "image/png" }
    }
  ];
}
```

Keep `ToolError` for failures that words can describe, such as an invalid URL.